Search for `between_tools` in the thinking settings of any Messages API application that currently calls Claude Sonnet 5.5, since that type is refused by the Opus model with ID `claude-opus-5-6`. The same migration adds a data retention requirement, lowers the default effort, and raises what input and output cost. These points are part of a longer set of changes between Claude Sonnet 5.5 and Claude Opus 5.6.